**Session config on CreateDeployment (Claude Managed Agents)**

CreateDeployment, the request that sets up scheduled sessions in Claude Managed Agents (beta), supports optional session config the same way as CreateSession. That includes `resources`, `vault_ids` (vaults holding credentials for MCP auth and environment variables) and `budget`, whose amount is in cents. The fragment below attaches a vault and a $25.00 cap.

```json
{
  "agent": "agent_abc123",
  "environment_id": "env_abc123",
  "vault_ids": ["vlt_abc123"],
  "budget": { "type": "limit", "max_list_cost": { "amount": "2500", "currency": "USD" } }
}
```